**Q: We still get a fair number of paper checks in the post, and I'm forever fixing details on gift records. If I hook our Chariot account up to Claude, is it only for looking things up, or can it do that work too?**

It goes beyond lookups. Once you connect your Chariot account through the Chariot plugin for Claude, you can look up donations, create them and reconcile them. The plugin also lets you process checks received by mail and edit donation details, so both of the chores you mention are covered. Connecting the Chariot account is the step that comes first.